Someone writing a command-line assistant for explaining log files wants Claude's words to show up in the terminal as they arrive. The stream hands over event objects, though, and only the text should reach the screen. The tool also needs the full reply afterwards.

In the Claude Java SDK, two `flatMap` calls narrow the stream to text deltas, the incremental pieces of text. The first keeps events that have a `contentBlockDelta()`, and the second keeps those whose delta has `text()`.

```java
MessageAccumulator accumulator = MessageAccumulator.create();
try (StreamResponse<RawMessageStreamEvent> streamResponse = client.messages().createStreaming(params)) {
    streamResponse.stream()
        .peek(accumulator::accumulate)
        .flatMap(event -> event.contentBlockDelta().stream())
        .flatMap(deltaEvent -> deltaEvent.delta().text().stream())
        .forEach(textDelta -> System.out.print(textDelta.text()));
}
Message message = accumulator.message();
```

Because `.peek(accumulator::accumulate)` sits before the `flatMap` calls, the `MessageAccumulator` sees every event ahead of the filtering. One pass over the stream both prints the text and builds the final message.